Halfway through moving a bike-share dispatch dashboard to the `anthropic` Python SDK 1.x, a developer is still opening files one by one to rename an HTTP import. She wants one switch that makes the whole running program use the library the SDK now uses.

Version 1.x of the SDK for the Claude API runs on `httpx2`, the maintained, API-compatible fork of `httpx`. Its function `httpx2.alias_httpx()` is that switch. After the call, `import httpx` resolves to `httpx2` and `import httpcore` resolves to `httpcore2` everywhere in the process, so the remaining files keep their imports.

```python
import httpx2

httpx2.alias_httpx()
```

Two conditions apply. The call has to execute before any code imports `httpx` or `httpcore`, and it is meant for applications such as this dashboard, never for libraries.